A ferry operator's timetable assistant runs on servers the company hosts, with model calls going to Microsoft Foundry. The developer heard from a friend on AWS that recently released Claude models tend to be picked up with no configuration, and he expects the same.

His setup works differently. On a self-hosted Claude Managed Agents server where `inference.provider` is `foundry`, a model newer than the server's release has to be added to the `model_id_overrides` setting. The same rule covers `vertex`, the value for Claude Models on Google Cloud (Google managed).

Agents name models by Claude API ID, such as `claude-opus-5-6`, and the server translates that ID for the provider. The override is still needed when his Foundry account uses the Claude API ID unchanged: in that case he maps the ID to itself. After editing the setting, he restarts the servers.